With a Terraform file freshly downloaded from the Claude Console, the lone backend developer of a meal-kit ordering assistant wants the exact steps to create the S3 bucket Anthropic will use. For an Enterprise Frontier Safeguards (EFS) customer-held bucket on Claude Platform, the sequence in bash or zsh is:

```bash
terraform init
AWS_REGION=us-east-1 terraform apply -var "bucket_name=<bucket name>" \
  -var "organization_id=<organization id>" -var "region=us-east-1"
```

Once the apply finishes, the developer presses "Test setup" in the Claude Console.

Anthropic recommends us-east-1, which is why it appears above. The Console's own command takes priority, though: when it names a different region, that region goes into both `AWS_REGION` and the `region` variable. The bucket and key are created wherever `AWS_REGION` points, and a bucket outside the region entered in the Console fails "Test setup".